**The diagnosis-only prompt in Claude Tag**

A diagnosis-only prompt asks Claude Tag to trace a failure to its cause and post the findings in Slack without opening a pull request:

```text
@Claude why is this failing? Trace it to a cause and post what you find — diagnosis only, no fix.
```

The prompt names its deliverable as a cause rather than a patch. That keeps the session from jumping ahead to code changes nobody asked for, and the decision about what to do with the diagnosis stays with the team.